`next_page` is the pagination token returned by the Claude API's List Plugins endpoint (`GET /v1/organizations/plugins`, Claude Enterprise organizations only). It is a string or null and sits beside `data`, the array of Plugins. Its value goes into the `page` query parameter, which holds at most 2048 characters, on the following request:

```
GET /v1/organizations/plugins?page=page_MjAyNi0wOS0xNlQxNDowNTowOVo
```

While `next_page` is set, a page may contain fewer Plugins than the `limit` page size, or none, so a client continues until the token is null.